`preferences.example.md` is a template preferences file in the daily-brief quickstart, found at `managed-agents/daily-brief` in the anthropics/claude-quickstarts GitHub repository. It configures an agent that runs on Claude Managed Agents as a scheduled deployment and posts one short brief to Slack each weekday. The values inside are placeholders: the Slack user ID `U0456789123`, channel names such as #example-brief and #example-support, the GitHub login `your-login`, and the repository `example-org/example-repo`.